In some Claude Code auto mode sessions, the classifier gives a single review to a piece of code Claude wrote, ahead of execution, and doesn't review the individual tool calls within it. To control those inner calls, you can add `deny` rules that block them or `ask` rules that force a prompt. Keep in mind that Claude can phrase Bash commands in ways those rules miss. This one-review-per-code behavior applies when Code Mode is on.